Two cleanups happen before parsing in the sample URL check for Claude's browser toolset (beta), which is not meant as a production policy. An address with no leading scheme gains `https://`, so `iana.org` is checked as `https://iana.org`. Backslashes become forward slashes, because that is how a browser interprets them in a web URL. The test for a leading scheme ignores case and lives in a constant called `SCHEME_PREFIX`, shown here for the TypeScript SDK.

```typescript
const SCHEME_PREFIX = /^[a-z][a-z0-9+.-]*:/i;

const withScheme = SCHEME_PREFIX.test(url) ? url : `https://${url}`;
const parsed = URL.parse(withScheme.replaceAll("\\", "/"));
```